Every time Diego launches Claude Code in his client's mobile app repository, it prints `Screen reader mode is off: project settings can't turn it on`. He is sighted, uses no speech software, and wonders whether something is broken.

Nothing needs fixing. The project's settings files ask for screen reader mode, the plain-text interface for tools such as VoiceOver and NVDA, and Claude Code ignores that request from a project. Someone who doesn't use a screen reader doesn't need to do anything.

If the line bothers him, Diego can stop it in either of two ways. He can add this to his user settings file:

```json
{
  "axScreenReader": false
}
```

Or he can remove the `axScreenReader` key and the `CLAUDE_AX_SCREEN_READER` variable from the project's `.claude/settings.json` and `.claude/settings.local.json`.